A veterinary clinic's booking system is written in Python, and its developer wants Claude to draft appointment reminders. Part of the code is plain scripts, part is asynchronous, and the clinic's owner has not yet settled on a cloud provider.

The Anthropic Python SDK fits this case. It gives Python applications access to the Claude API and installs with one command:

```bash
pip install anthropic
```

Both halves of the codebase are covered, because the SDK supports synchronous and asynchronous operations. It also supports streaming, which delivers a reply in pieces. For the cloud question, the SDK integrates with five platforms: Amazon Bedrock, Claude Platform on AWS, Claude Models on Google Cloud (Anthropic managed), Claude Models on Google Cloud (Google managed), and Microsoft Foundry.